The monitoring checklist for a hotel housekeeping scheduler has a rule that every piece of agent activity must match an entry in the tracing backend. The reconciliation job keeps flagging gaps, and the developer suspects that the exporter is dropping data.

The scheduler uses Claude Managed Agents, in beta under the header `managed-agents-2026-04-01`, with async tools. OpenTelemetry spans, the timed entries that make up a trace, are supported in such a session, but two things never get one:

* a script
* a call that has no event

An absent span for either of these is expected and is no sign of lost data. The developer should remove both from the reconciliation rule. The job can instead look for turn spans and for the spans of calls that the API runs, each of which is a child of the turn span in which the call runs.